New hires at a hosting company keep starting Claude Code inside the `infra` folder without the team's infrastructure plugin. The tech lead has added a reminder to the onboarding notes, but she wants people to be told before they type their first request.

The `cwd` signal of plugin relevance does that. When a plugin's `cwd` pattern matches the session's working directory and the plugin is not installed, Claude Code shows a one-line session-start notification before the user sends a first message. She adds this to the plugin's entry in `marketplace.json`:

```json
"relevance": {
  "signals": {
    "cwd": ["infra"]
  }
}
```

Among the relevance signals, only `cwd` can match at session start. The marketplace must be allowlisted in managed settings for terminal users to see the notification, and it stops appearing when `spinnerTipsEnabled` is set to `false`.